The Claude API's response is the only ground truth for preserved thinking, meaning whether replayed `thinking` blocks still match the conversation that produced them. A client-side diff of consecutive requests can be wrong in two directions. It can miss an edit it has no view of, such as changed media bytes behind a URL or a change in a part of the request left out of the capture. It can also flag a change that the API tolerates. The response has neither weakness.